**Two hundred cost codes would mean two hundred requests**

The beta Admin API for Claude Enterprise project tags adds values to a tag key's list singly, one per request. An organization with a long list of codes for its claude.ai projects has a shortcut, provided an owner does the work: put the codes in a CSV file and import it. Review the file beforehand for sensitive information, since every person in the organization can see the values. The import is on the claude.ai tags page, located at `https://claude.ai/admin-settings/tags`.